**I'm writing a runbook for AKS pods that reach the Claude API via Entra Workload Identity. In what sequence do the Azure and Kubernetes steps go?**

Entra Workload Identity federates a Kubernetes service account with a user-assigned managed identity. On Azure Kubernetes Service (AKS), set it up in six steps:

1. Enable the OIDC issuer and workload identity on the cluster, and capture the issuer URL.
2. Create a user-assigned managed identity, noting its Client ID and Object (principal) ID.
3. Create a Kubernetes service account annotated with that Client ID.
4. Create a federated credential on the identity, trusting the cluster's issuer for that service account.
5. Label the pod and set its service account.
6. Fetch a sample Entra token from a labeled pod and decode it.

The decoded claims are what your Anthropic federation rule will evaluate.